**The import wizard says "Downloading the program that converts your chats…". What is it downloading?**

It's fetching the Claude CLI binary, the helper program that Claude Desktop on third-party (3P) uses to run claude.ai imports as well as your conversations. You see **Downloading the program that converts your chats…** when you click **Import** and your computer doesn't have the version of the binary that the app needs. Claude Desktop 4.23118.0 or later handles that case by trying to download the binary before the import begins, and the wizard displays this message during the wait. The behavior belongs to 4.23118.0 and later versions.